Anthropic's partnership with Diode Computers, which improved how Claude Sonnet 4.5 and subsequent models were trained to generate circuit board reference designs, can be replicated elsewhere, Anthropic says. It can be repeated with any company in any domain or industry where Claude is deployed in an agentic manner on tasks with clear success and failure criteria. Anthropic calls tasks that require deep subject matter expertise and domain-specific processes, tools and workflows great candidates for closer collaboration.